`model_request_failed_error` isn't unique to async tools. On a Claude Managed Agents (beta) session's stream, other failed model requests use the same type. A session with async tools adds two causes worth checking. The Messages API may be refusing async tools for the thread's model or for your organization, or the workspace may not allow the session's inference geography.